**I heard the bid comparison is the exception to the print-everything rule in the Claude for Manufacturing supplier-quote-request skill. True?**

True. It is the one report the skill saves as a page instead of printing, at `sourcing-output/bid-comparison.html`. The page follows a set order: the recommendation and next-step question come first, then the table with its Readiness column, then the drafts expanded, then the detail. The reply itself carries a short summary plus every draft in full. A fallback covers the case where no file can be written, and then the whole comparison is printed in the reply. The comparison, its figures block and the recommendation are all internal documents.